**How to request a pre-earnings preview with the equity-research plugin**

This guide covers the `earnings-preview` slash command, part of the equity-research vertical plugin in Anthropic's anthropics/financial-services repository (Claude for Financial Services). A vertical plugin there is a bundle of skills, slash commands and data connectors for one area of financial services.

1. **Confirm that the command fits the job.** Its stated description is "Build a pre-earnings preview with scenarios". Choose it when a company has yet to report earnings and you want an analysis prepared beforehand.

2. **Supply a ticker if you have one.** The argument hint is `[company ticker]`, meaning the company's stock symbol. Whenever a ticker accompanies the command, Claude is instructed to use it.

3. **Or leave the argument empty.** Running the command without a ticker is also covered. In that case the instructions have Claude ask you which company is reporting, so be ready to name it.

4. **Know what the command asks for.** Claude is told to load the `earnings-preview` skill and assemble a pre-earnings analysis with three parts:
   - consensus estimates, meaning analysts' combined forecasts for the company;
   - key metrics to watch;
   - bull/base/bear scenarios, meaning optimistic, central and pessimistic outcomes.

5. **Review the result.** Check the draft for all three parts, then have it reviewed. According to the repository's README, its agents draft analyst work product for review by a qualified professional and do not make investment recommendations, and every output is staged for human sign-off. The README adds that nothing in the repository constitutes investment, legal, tax or accounting advice, and that you are responsible for verifying outputs.